Restricted models could not be selected and carried an explanatory badge in Claude Desktop from v1.14271.0 (2026-06-18), which also made the list reflect the default model the organization allowed. Two days earlier, v1.13576.0 (2026-06-16) had disabled models that were unavailable at the time rather than letting them fail on selection, added a capability description to every model, placed three headline models at the top, and grouped older models and context-size variants under "More models". Both sets of changes were made to the Code model picker.